A data engineer looks up the stored configuration for a chain his company uses in TRES Finance and is puzzled that some chains never show up in the results.

The top-level `platformSettings` query in the TRES MCP GraphQL API returns only platforms or accounts with explicit overrides. A platform running entirely on defaults does not appear. The tres-settings-management skill of the TRES Finance plugin for Claude Code gives this structure:

```graphql
query {
  platformSettings(platform: ETHEREUM) {
    results {
      settingsId
      platform
      internalAccountId
      platformSettings {
        commitStrategy
        calculateBalanceDiff
        minLastSyncedAt
        maxToDate
      }
    }
  }
}
```

Each entry under `results` carries `settingsId`, `platform`, `internalAccountId` and a nested `platformSettings` object. The four nested fields shown are examples; `introspect("PlatformSettingsObjectType")` returns the full list.